Every night, a scheduled Claude Code run tidies the image folders of a museum's online catalogue, renaming and moving files. Amara, the archivist who set it up, uses accept edits mode for the job. She is about to update and wants the moves to keep working while nobody is at the keyboard.

Claude Code 2.1.340 changed accept edits mode, one of its permission modes, to ask before every `mv`, the shell command that moves or renames files. Because of this, headless, background and scheduled runs in that mode now need an allow rule, a permission rule that approves a command in advance. The changelog gives this example:

```
Bash(mv *)
```

Amara adds that allow rule for her scheduled run. Without such a rule, an interactive session in accept edits mode asks her before each `mv`.